**Naming a port such as 2222 in a shared link**

If the remote machine that your team uses accepts SSH connections on a particular port, for example 2222, you can put that number in the link that opens a new SSH session in Claude Desktop. Any number from 1 through 65535 is accepted, and you may also leave the port out. It goes in the `ssh_port` parameter, next to the required `ssh_host`, as in `claude://code/new?ssh_host=dev.example.com&ssh_port=2222`. Recipients need Claude Desktop v2.110.0 or later to use the link.